Getting metadata back for a newly stored file, along with an error value to check, is the result of a Files API upload in the Claude API Go SDK. The caller passes a context and fills in an `anthropic.FileUploadParams` struct. Habit may suggest `New` or `Create`, but the correct method is `client.Files.Upload`, used without a beta header in SDK 1.65.0 and later.

```go
// report is an open PDF file
uploaded, err := client.Files.Upload(ctx, anthropic.FileUploadParams{
    File: anthropic.File(report, "report.pdf", "application/pdf"),
})
if err != nil {
    log.Fatal(err)
}
fmt.Println(uploaded.ID)
```